# The two non-blocking exceptions in the Anthropic Terraform provider's review rules

The Anthropic Terraform provider manages an Anthropic organization and Claude Managed Agents resources as code. Its repository, anthropics/terraform-provider-anthropic, has a REVIEW.md that treats the base branch as released and blocks any change that makes existing configurations, state or applies work worse under the head (the pull request's version). Two kinds of change look like breaks and are still allowed.

| | Error moved from apply to plan | Break with a state migration |
|---|---|---|
| What changes | A validator, `ValidateConfig` or `ModifyPlan` raises a new plan-time error | A resource type is renamed, or one of its attributes changes type, shape or name |
| Core condition | Every rejected plan is one whose apply already fails on the base | The same pull request migrates existing state, so a resource created under the base still plans, applies and destroys under the head |
| Accepted cost | A `terraform plan` gate that passed now fails, and the error holds up the rest of the workspace until the configuration is fixed | Users may have to edit their configuration, and each schema `Version` bump makes `terraform state show` fail until the first apply and leaves new state unreadable to an older provider |

The first cost is accepted because the apply behind that plan never succeeded.

In the second case, a changed attribute needs a schema `Version` bump and a `StateUpgrader`, while a renamed resource type needs `MoveState`. Data sources and the provider block hold no state to migrate, so they never qualify.

Both exceptions put the burden on the pull request, which has to show that the conditions hold. A condition that is unmet or merely not shown makes the change an ordinary break, and so does any part of the change that reaches beyond its case.